**Q: My company's Claude organization didn't show up when I signed up, and the link a coworker forwarded me is dead. How else do I get in?**

Finding an organization at signup, called organization discovery, is only one route into a Claude Team or Enterprise organization. There are three others:

- **Invite link:** an admin shares a link that lets you join directly.
- **Email invitation:** an admin or an existing member sends you an invitation by email.
- **Admin invitation:** an admin adds you directly from admin settings.

As for your link, an invite link stops working once the admin disables or regenerates it. Ask your admin to share a new one.